**I'm new to this. If I add the Checkly plugin to Claude, what can the agent actually look at in my account?**

According to its Claude marketplace listing, Checkly MCP, which is Checkly's official MCP server, lets an agent inspect seven kinds of things: checks, test sessions, Rocky root cause analysis, result assets, status pages, incidents and account context. That range covers the monitoring side (checks and their result assets), the testing side (test sessions), the diagnosis side (Rocky root cause analysis) and the communication side (status pages and their incidents). Account context rounds it out, and the server's tool list includes `get-account-entitlements` and `list-account-members` for that part.